**Questions and answers: summaries and handoffs in Claude Code**

The answers follow Anthropic's guide "Using Claude Code: session management and 1M context," dated April 15, 2026.

*What does `/compact` do?*
It asks the model to summarize the conversation, then swaps the history for that summary. Some information is lost, but the user is spared any writing, and Claude might be more thorough in capturing important learnings or files. It fits a session that is mid-task and weighed down by stale debugging or exploration.

*Why did an automatic summary lose something that mattered?*
Anthropic has often found that bad compacts can happen when the model can't predict the direction of the work. After a long debugging session, the summary might omit a side warning that the user raises in the very next message. The guide adds that the model is at its least intelligent point when compacting, owing to context rot, the degradation of performance as context grows.

*What can a user do about that?*
The one-million-token context leaves more time to compact proactively and describe what comes next. The command accepts instructions:

```
/compact focus on the auth refactor, drop the test debugging
```

*Can Claude write a note about a failed attempt?*
Yes. With "summarize from here" or the `/rewind` slash command, Claude can summarize its learnings into a handoff message, much like a note from a future self telling the earlier Claude what was tried without success.

*When should work go to a subagent instead?*
A subagent has its own clean context and returns only its result. The test used at Anthropic is "will I need this tool output again, or just the conclusion?" Claude Code invokes subagents automatically, and users can also ask for one to check work against a spec file, summarize another codebase's auth flow, or write docs from git changes.